Research preview is the release status of Dreams on the Claude API. Dreams belong to Claude Managed Agents and let Claude curate an agent's memory store from past sessions. Using them requires asking for access first, through the form at https://claude.com/form/claude-managed-agents. Two beta headers apply to the feature: `managed-agents-2026-04-01` and `dreaming-2026-04-21`.